**Q: Our newer Claude Code users keep handing it giant tasks and getting poor results. Is there a name for this, and a fix?**

Anthropic's guide on scaling agentic coding calls this the "do everything" trap. As the guide explains it, agentic tools are enthusiastic but don't always have enough context to be impactful, and new users often give them massive, unbounded tasks with poor results. The solution it proposes is test-driven development (TDD), in which tests are written before the code that must pass them. According to the guide, TDD gives the agentic coding tool two things: guardrails and clear success criteria.